**Before and after: a CI job that kept authenticating with its old key**

A CI job runs an Anthropic SDK script and a few `ant` CLI commands. Its owners added Workload Identity Federation (WIF), which replaces a stored API key with a short-lived token exchanged for an identity provider's JWT.

*Before:*

```bash
export ANTHROPIC_API_KEY="<old key>"
export ANTHROPIC_FEDERATION_RULE_ID="fdrl_..."
export ANTHROPIC_ORGANIZATION_ID="<UUID>"
export ANTHROPIC_IDENTITY_TOKEN="<OIDC JWT>"
```

The SDK script never reached federation. The SDK checks five sources and stops at the first that yields a credential: constructor argument, `ANTHROPIC_API_KEY` or `ANTHROPIC_AUTH_TOKEN`, `ANTHROPIC_PROFILE`, federation variables, and finally the active profile. The key is second and the federation variables are fourth, so the key overrode them entirely.

The `ant` steps hid the problem. They selected a federation profile with the `--profile` flag, which does not follow that order. In the latest version of `ant`, API requests that use a profile passed with `--profile` disregard `ANTHROPIC_API_KEY`, `ANTHROPIC_AUTH_TOKEN` and `ANTHROPIC_BASE_URL`. Had those steps named the profile through `ANTHROPIC_PROFILE` instead, it would have ranked below the key.

*First attempt at a fix:*

```bash
export ANTHROPIC_API_KEY=""
```

This was rejected. A variable that holds an empty string can still occupy its place in the precedence chain.

*After:*

```bash
unset ANTHROPIC_API_KEY
unset ANTHROPIC_AUTH_TOKEN
export ANTHROPIC_FEDERATION_RULE_ID="fdrl_..."
export ANTHROPIC_ORGANIZATION_ID="<UUID>"
export ANTHROPIC_IDENTITY_TOKEN="<OIDC JWT>"
```

With both variables gone, no constructor credential and no `ANTHROPIC_PROFILE`, the federation variables are the first source that yields a credential for the SDK script.